# Test plan for a Claude Managed Agents tool call handler (TypeScript)

The unit under test receives events from a Claude Managed Agents session and replies through `client.beta.sessions.events.send`. Stub that method and record what it receives. Also stub the developer's `callTool(name, input)`, which executes a custom tool, and the functions that ask for approval.

The behavior depends on `evaluated_permission`, the field on a tool call event that tells the client how to treat the call.

**Case 1: `agent.custom_tool_use` with `"allow"`.** Expect one run of `callTool` and no `user.tool_confirmation`. The only event sent has this shape:

```typescript
{
  type: "user.custom_tool_result",
  custom_tool_use_id: event.id,
  content: [{ type: "text", text: await callTool(event.name, event.input) }],
}
```

**Case 2: `"ask"`, and the stubbed user approves.** Expect two events, and assert their order. The `user.tool_confirmation` with `result: "allow"` comes first, and the `user.custom_tool_result` comes second. Fail the test if the result is absent, because a confirmation carries no tool output.

**Case 3: `"ask"`, and the stubbed user declines.** Expect exactly `{ type: "user.tool_confirmation", tool_use_id: event.id, result: "deny" }`. Assert that `callTool` was never invoked and that no result was sent.

**Case 4: a denied custom tool call.** Expect zero sends and zero runs. The server takes care of the answer.

**Case 5: `agent.tool_use` with `evaluated_permission === "ask"`.** Built-in tools use this event type instead of `agent.custom_tool_use`. Expect a `user.tool_confirmation`. A handler that only has a custom tool branch fails here.

**Case 6: `agent.mcp_tool_use` with `"ask"`.** MCP tools have their own event type as well, and the expectation matches case 5.

**Case 7: an unattended run.** With no person available, a paused call must be answered with `"deny"`.